**Q: Our runner image has a detailed `CLAUDE.md`, and I also added one to the branch that gets checked out. PR Steward follows neither. Why not?**

A: A PR Steward session treats instruction files differently. On a Claude Code self-hosted environment (public beta, Team and Enterprise plans), Claude Code loads no `CLAUDE.md` or rules file from the runner in a PR Steward session. That exclusion covers both places you tried: the runner image and the repository's checkout on the runner. PR Steward reads the repository's instruction files from the repository's default branch instead, so put whatever it should follow there.